**Q: Why would a compaction's summarization step suddenly cost about five times more on Claude Sonnet 5?**

Check whether the request that triggered the compaction also broke the prompt cache. Compaction summarizes a long conversation, and that pass is cheap when it can read the context from the cache. On August 25, 2026, Anthropic ran six triage-agent sessions on Claude Sonnet 5 through the Claude API, with the 5-minute cache, and placed an effort switch (low to default) and one added tool on the triggering request. The summarization pass had to write the 81,000-token context to the cache instead of reading it, and cost $0.21 at list prices. The same pass cost $0.04 in sessions where both changes waited for the first request after compaction.